A network engineer notices an extra private network in a shared cloud account after a teammate deployed an agent's infrastructure, and the account can hold only so many. The CLAUDE.md of riv2025-long-horizon-coding-agent-demo, the archived re:Invent 2025 coding agent, explains how this happens: a CDK deploy without the `vpcId` parameter creates a new VPC, the AWS term for such a network.

Since the project's AWS account has a VPC limit, the file says to always supply the ID of the existing VPC with `-c vpcId=` when running `cdk deploy`. The alternative is the Makefile target, which passes the value automatically:

```bash
make deploy-infra
```

The README's setup steps have each user copy `Makefile.local.example` to `Makefile.local` and set `VPC_ID` there, along with `AWS_PROFILE`, `AWS_REGION` and `GITHUB_REPO`.